**Pre-launch checklist for a self-hosted SDK worker**

Go through these items before sending sessions to a worker built with the Python, TypeScript or Go SDK for a self-hosted Claude Managed Agents environment (beta, header `managed-agents-2026-04-01`). Option names are Python's unless marked.

**File access**

- [ ] *Nothing depends on path options to restrain shell commands.* `AgentToolContext`, the context in which tool calls execute, confines only `read`, `write`, `edit`, `glob` and `grep`. It is a guardrail and not a sandbox, and neither `allowed_roots` nor `read_only_roots` limits `bash`.
- [ ] *Memory store paths aren't maintained by hand.* `EnvironmentWorker`, the helper that handles polling, setup and tool runs end to end, adds the session's memory store directories to `allowed_roots` (TypeScript: `allowedRoots`; Go: `AllowedRoots`) on its own.
- [ ] *Stores that shouldn't be edited are attached with `access: "read_only"`.* `EnvironmentWorker` places their directories in `read_only_roots` (TypeScript: `readOnlyRoots`; Go: `ReadOnlyRoots`), where `write` and `edit` refuse paths. The `bash` caveat above applies here as well.

**Stop signals, if you use the work poller**

The work poller (`work.poller()`) claims items from the queue and passes them to your loop.

- [ ] *You know who posts the stop.* `auto_stop` (TypeScript: `autoStop`; Go: `AutoStop`) is on by default, so the poller posts a stop for each item when the loop body is done with it.
- [ ] *It is off if the loop calls `handle_item()`* (TypeScript: `handleItem()`; Go: `HandleItem()`), which posts the stop itself.
- [ ] *It is off if the loop launches a sandbox and moves on.* The worker in that sandbox must then post the stop when the session's work ends. `ant beta:worker run` and `handle_item()` both do this, and any other worker you put there has to do the same.